Three prospects are on Kenji's calendar this month. One is an executive holding much of her wealth in her employer's shares, one is a shop owner comparing him with automated investing apps, and one is a retiree watching every dollar of cost. He does not want to send them identical pitches.

Step 3, Customization, of the investment-proposal skill in anthropics/financial-services (meeting-prep-agent plugin) tells Claude how to adjust. The tone should match the prospect, whether corporate executive, small business owner or retiree. A concentrated stock position, like the executive's, should be addressed directly. When a prospect is comparing the firm to robo-advisors, as the shop owner is, the proposal should emphasize the planning and relationship value. For a price-sensitive prospect such as the retiree, it should "lead with total value and outcomes, not just fees".